**Q: I send Claude 1280x720 screenshots of a 1920x1080 desktop and click exactly where it says. The pointer always falls short. Is the model just inaccurate?**

A steady drift in one direction points to missing scaling. With the computer use tool, Claude's coordinates refer to pixels in the screenshot you returned, so they need converting before they apply to a display of another size. Multiply each one by screen size over screenshot size, as in this Python example:

```python
def execute_click(x, y):
    screen_x = x * 1920 / 1280
    screen_y = y * 1080 / 720
    perform_click(screen_x, screen_y)
```

Here `perform_click` is your own click function. On macOS Retina displays, also account for the 2x device pixel ratio, either by downscaling the screenshot by 2x or by halving the returned coordinates.